A structured, cited comparison table of recent CRISPR off-target detection methods is one result a researcher can request from Claude when it has literature tools. Evidence synthesis of this kind can draw on searches across PubMed, Europe PMC and bioRxiv, summaries and key findings extracted from papers, and citation networks analyzed with Semantic Scholar. Temporal analysis identifies trends, and ClinicalTrials.gov data serves for cross-referencing against clinical trials. These tools reach Claude through ToolUniverse, available in the Claude Desktop App as a desktop extension.